# Three layers, three blast radii: a tour of the Claude API prompt cache

Picture a Claude API request as a stack that is read in a fixed order: `tools` first, `system` second, `messages` last. Prompt caching stores a prefix of that stack. When something changes at one layer, that layer and all layers after it can no longer be read from cache. The earlier a change sits, the more it costs.

## The `tools` layer

Tool definitions come first, so they are the most expensive thing to edit. Rewording one tool's `description` or adjusting its `input_schema` invalidates the tools, system and messages caches together.

## The `system` layer

Two feature toggles strike here: web search and citations. Enabling or disabling either one between requests invalidates the system cache and, following the order of the stack, the messages cache too.

## The `messages` layer

The last layer is invalidated by three kinds of request change:

- sending a different `tool_choice`
- sending a different `disable_parallel_tool_use`
- going from no images to images, or from images to none

## Settings with a model-dependent reach

Reasoning settings don't map to one fixed layer. Changed thinking parameters invalidate the messages cache on every model. On models that render the thinking configuration ahead of the tools and system prompt, those two caches are lost as well.

The effort setting, `output_config.effort`, is similar but less absolute. A new value can invalidate the messages cache, and on some models it can also invalidate the tool and system caches. One case is not a change at all: a request that states the default effort explicitly is equivalent to a request that omits the field.